**`uv` commands that set up a Python MCP server project**

`uv init weather` creates the project directory for a Python Model Context Protocol (MCP) server, `uv venv` creates its virtual environment, and `uv add "mcp[cli]"` installs the Python MCP SDK once the environment is active. The last step is creating the server file, `weather.py`. On macOS/Linux the full sequence is:

```bash
uv init weather
cd weather
uv venv
source .venv/bin/activate
uv add "mcp[cli]"
touch weather.py
```

Windows differs in three lines, using `.venv\Scripts\activate`, `uv add mcp[cli]` and `new-item weather.py`.